**Model family names in Claude Tag switch requests**

A model family, such as Opus, can stand in for a specific version when a user asks Claude Tag to change models in Slack. A request like "use the latest Opus here" makes Claude move to the newest model of that family that the user's organization offers. The result is therefore bounded by the organization's list of models. Claude Tag is available on Team and Enterprise plans.